How long a cached prompt lives can be stated explicitly when calling the Claude API from Java, though a request does not have to state it. Developers who want to choose the lifetime set it on the cache control object itself. In the Claude Java SDK that means calling `.ttl(...)` on `CacheControlEphemeral.builder()` with either `CacheControlEphemeral.Ttl.TTL_5M` or `CacheControlEphemeral.Ttl.TTL_1H`.

```java
TextBlockParam.builder()
    .text(longSystemPrompt)
    .cacheControl(CacheControlEphemeral.builder()
        .ttl(CacheControlEphemeral.Ttl.TTL_5M)
        .build())
    .build();
```